Marcus runs long automated refactoring jobs with Claude Code on a small server. The jobs connect many MCP tools and edit hundreds of files. Tool calls feel slow, memory climbs and the disk fills up, so he has been pricing a larger machine.

He should check `claude --version` first, because Claude Code 2.1.208 (July 14, 2026) reduced all three costs. It cached tool-pool assembly in print/SDK sessions with many MCP tools, which gave up to 7x faster tool rounds at high tool counts. It bounded the file edit read cache to 16 MB instead of pinning up to 1,000 full files. It also pruned superseded file-history backups, which bounded checkpoint disk usage and made session transcripts up to 79x smaller in edit-heavy sessions.

Both multipliers are upper bounds tied to those conditions, so Marcus updates and measures his own jobs.